**Q: I cover a few stocks and every earnings night I have to update my model and make a slide for the PM. Which Claude product should I use for that? Is it all one app?**

Anthropic's workflow for this uses three products, each with its own job. Claude Cowork comes first: it pulls the earnings release and call transcript through the S&P Global connector and cross-references them against the model in your attached folder. Claude for Excel comes next, and the cell edits happen there with the workbook open. Claude for PowerPoint is last, where you open the deck and build the page for the meeting.

You take a short brief from Cowork into Excel, and the conversation then carries from Excel into PowerPoint.